The production-setting diff is the change that closes a preserved-thinking migration on the Claude API. It contains only the `prefix_mismatch_behavior` value, `"error"` or `"drop_block"`, which determines how a model like Opus 5.5+ or Claude Fable 5.1 treats thinking whose earlier conversation was edited. It is kept apart from the fixes and applied after all of them, with explicit approval. One condition comes first: the slice, meaning the captured conversations replayed for measurement, must show zero new drops for every cause that was fixed.